**When a plugin change shows up in Claude Code**

After a change to a Claude Code plugin, the next session is the point at which it takes effect, and there is no need to restart. Installing and enabling are two distinct stages: installing a plugin registers its components with Claude Code, whereas enabling it is what makes them usable. The plugin-structure skill in Anthropic's plugin-dev plugin sets out these stages under the name discovery timing.